**I got a chat task by accident**

Olu, a data engineer, set up a weekly job to look over his pipeline code. He picked a weekly schedule, left the repository field empty and saved. What he ended up with was a scheduled task for claude.ai chat, not one that runs Claude Code.

The clue was in the **New scheduled task** dialog. When its **Repository** row says **Picking a repository makes this a Claude Code task**, selecting a repository is what makes the task run Claude Code in a cloud session. Skipping the repository in that case and adding only a schedule trigger creates a scheduled task for claude.ai chat.

Olu opens the dialog again, selects his GitHub repository in that row, chooses the schedule and clicks **Create**. He now has a Claude Code cloud scheduled task, a feature in research preview on Pro, Max, Ultra, Team, and Enterprise plans.